A consulting firm's technical director has four requests on her desk: written notes from client calls, archived recordings, a helper that uses AI during meetings, and a way to watch call quality. She wants reference designs before assigning engineers.

The Zoom plugin's `meeting-sdk/linux` skill, which covers headless bots on the Zoom Meeting SDK for Linux, documents production bot architectures in `concepts/high-level-scenarios.md`. That file holds four scenarios:

1. Transcription bot (`#scenario-1-transcription-bot`)
2. Recording bot (`#scenario-2-recording-bot`)
3. AI meeting assistant (`#scenario-3-ai-meeting-assistant`)
4. Quality monitoring (`#scenario-4-monitoring-quality-bot`)

Each of her requests lines up with one scenario. In the skill's path for newcomers, this file is the second stop, after the quick start guide `linux.md` and before `meeting-sdk-bot.md`. An auto-join and recording bot is covered separately in `meeting-sdk-bot.md`.